Farah operates a Model Context Protocol (MCP) server for a museum's ticketing system. Her logs show some requests arriving with no protocol version in their HTTP headers, all from a partner's client that has not been updated in a long while. She has to decide whether to serve or refuse them.

Protocol versions earlier than `2025-06-18` did not define the `MCP-Protocol-Version` header, so clients built on them leave it out. The Streamable HTTP transport, revision 2026-07-28, ties the answer to what her server supports.

If it supports clients on those earlier versions, it MAY handle a request without the header as protocol version `2025-03-26`. This fallback is permitted, not required. If it does not support such clients, it MUST reject any request that lacks the header. Keeping the partner working through this fallback means supporting those older clients.